Someone writing a cold outreach message, preparing a discovery call, drafting a proposal or RFP response, or posting on social media finds the same five items in guidelines from Tribe AI's Brand Voice plugin for Claude Cowork. These are a sample opening line, do's, don'ts, an opening approach and a description of overall tone. The plugin's guideline template spells the format out for cold outreach, marks the other three "same structure", and titles the group Context-Specific Guidelines.